**Anthropic Directory**

The Anthropic Directory, found at https://claude.ai/directory, lists connectors that Anthropic has reviewed against its listing criteria before adding them. That review has a defined limit: Anthropic doesn't security-audit any MCP server, and it doesn't manage any MCP server either. Claude Code administrators who decide which servers may run in their organization should not read a Directory listing as a security audit.